## Questions from a gateway operator reading Claude Code request logs

**Why do some requests name `claude-opus-4-8` and others `us.anthropic.claude-opus-4-8`?**
The developers connected differently. By default, Claude Code sends Anthropic IDs such as `claude-opus-4-8` in the Anthropic Messages format. In the Amazon Bedrock or Google Cloud's Agent Platform format it sends the provider's form, and `us.anthropic.claude-opus-4-8` is the Amazon Bedrock example.

**Can a provider ID come from someone signed in to a Claude apps gateway?**
Yes. With sign-in to that gateway, which is Anthropic's self-hosted one, the default is an Anthropic ID, but a model the gateway lists only by its provider's ID is requested by that ID. Before v2.1.354, Claude Code sent Anthropic IDs.

**Does Claude Code adapt to my upstream when `ANTHROPIC_BASE_URL` is set?**
No. Setting `ANTHROPIC_BASE_URL` to the gateway selects the Anthropic Messages format. Claude Code regards the gateway as the Claude API and can't see which upstream provider receives the forwarded request.

**Why do requests for my alias include effort and context management?**
In the Anthropic Messages format, a model ID that Claude Code doesn't recognize gets everything current Claude models accept on the Claude API, with adaptive reasoning, effort and context management included. An Amazon Bedrock or Agent Platform upstream can reject those fields.

**Why are session titles generated by the main model?**
That is the default for background tasks in the Anthropic Messages format. The default Haiku model takes over only when `ANTHROPIC_API_KEY` or `apiKeyHelper` provides an Anthropic Console key and `ANTHROPIC_AUTH_TOKEN` is unset. To choose the model yourself, pin it with `ANTHROPIC_DEFAULT_HAIKU_MODEL`.